**Ctrl+_ and 80%: two Claude Code changes from July 2025**

To leave existing Ctrl+U behavior intact and line up with zsh's undo shortcut, Claude Code 1.0.45 assigned Ctrl+_ to prompt input undo on July 10, 2025; three days earlier, version 1.0.44 had placed that action on Ctrl+U. A value of 80%, up from 60%, took effect with Claude Code 1.0.51 on July 11, 2025, as the auto-compact warning threshold.